**Q: Got this from Claude in Slack: "Session failed to start: the session container never connected — please try again". What container? Did I misconfigure something?**

The container is the compute container that a Claude Tag session runs in, and this message means it didn't come up in time. The failure is transient, so the response is a retry and not a configuration change. To retry, mention Claude in the same thread where the message appeared. You'll know it worked when the session starts and Claude begins the task. Like other session start errors in Claude Tag, this one shows up before any work begins.